What is being sold, on what indicative timeline, what the company does and why it wins, its headline revenue, EBITDA, growth and margins, and 5-7 key selling points presented as investment highlights: these are the items placed at the front of a Confidential Information Memorandum. Anthropic's cim-builder skill, part of the Investment Banking plugin in anthropics/financial-services, groups them together as the Executive Summary.